**Q: After a lot of back-and-forth, my bucket list app from Claude finally looks exactly how I wanted. Now I want a reading tracker too. Do I need to define the whole look again from nothing?**

You don't. Once Claude has produced an aesthetic you like, you can ask it to apply that aesthetic to another tool. For your case, say "Use this same design system for a reading list tracker." The pattern carries over to other ideas as well, for example "Make me a gift ideas app with this exact visual style." The back-and-forth on the bucket list app already defined the feel, so the new request can point to that style and concentrate on what the new tool should track.